If requests from the Anthropic TypeScript SDK go out without `traceparent` or `baggage` headers, check whether a propagator was ever registered. The SDK relies on the globally registered OpenTelemetry propagator to send both headers, and a `TracerProvider` from `@opentelemetry/sdk-trace` brings none along. The remedy is to combine `new W3CTraceContextPropagator()` and `new W3CBaggagePropagator()` in a `CompositePropagator`, all three from `@opentelemetry/core`, and pass the result to `propagation.setGlobalPropagator`.

```typescript
const propagator = new CompositePropagator({
  propagators: [new W3CTraceContextPropagator(), new W3CBaggagePropagator()],
});
propagation.setGlobalPropagator(propagator); // propagation is from @opentelemetry/api
```